"Which of my folders can this connection reach?" is the kind of question a person may ask on first using Folder through its Claude Marketplace plugin. One skill in the Folder plugin is intended for first use and for questions about reach. Beyond the reachable folders, it covers the difference between reading and changing, how to connect again, guest folders, the apps and undo. That skill is `folder-onboarding`.